Project tags in Claude (beta, Enterprise plans) count spend only from the point they take effect, about two hours after being set. Usage during that window may stay under the previous tag or under no tag, and earlier spend in the project never counts toward the new one. For that reason tags should be added before work starts. Changing a tag leaves past spend alone, with usage staying under whatever tag the project had at the time.